`session_thread_id` controls how far a `user.interrupt` event reaches in a multiagent Claude Managed Agents session. The `user.interrupt` event, sent through `POST /v1/sessions/{id}/events`, halts an agent while it is running. When the request names a thread with `session_thread_id`, only that thread stops. Omit it and the interrupt stops every non-archived thread in the session, the primary thread among them. Leaving the value out never means "primary thread only."